**Cost per line divides by zero**

A travel booking company computes a monthly ratio of Claude Code spending to lines written. The script crashes on several engineers whose line count is zero, although their repositories are busy. The organization uses customer-managed encryption keys (CMEK).

With CMEK, Anthropic leaves some details of Claude Code and Cowork use out of usage analytics to protect the organization's data. In the user activity data of the Claude Enterprise Analytics API, this affects three fields in `claude_code_metrics.core_metrics`:

- `lines_of_code` (lines added and removed) can be zero.
- `commit_count` can be zero.
- `pull_request_count` can fall below the true number of pull requests.

Skipping the zero rows would hide the crash without fixing the ratio. An organization with CMEK should not use these numbers to measure how much it uses Claude Code or Cowork, so the ratio should be retired.